Cloud sessions in Claude Code are disabled for organizations on Claude for Enterprise that have Zero Data Retention (ZDR) enabled, and this includes cloud sessions started from the Desktop app. They need session data stored on the server, and that data includes the conversation history with its prompts and completions. Because the unified Chat and Cowork experience requires cloud sessions, ZDR disables it as well.